**Three things share one legacy workspace key for the Claude API: a backend that has an identity provider, a notebook on my own computer, and a reporting tool on a server with no identity provider. Is there one replacement for all three?**

Choose per location, because the right replacement depends on where the code runs.

- **The backend with an identity provider:** use Workload Identity Federation, which needs no long-lived key.
- **The notebook on your computer:** use CLI sign-in.
- **The reporting tool:** it counts as other code, so use a personal key or a service account key.

For that last one, a personal key suits a tool that only you run. If the tool is shared or unattended, give it a service account key, which doesn't stop working when one person leaves.